**Six settings for a Zoom Meeting SDK app**

A Zoom Meeting SDK app draws on six standard pieces of configuration: a signature issuer identity, a signature generation secret, a meeting to join or start, a passcode, a signature role and a host authorization token. In that order, their `.env` keys are `ZOOM_SDK_KEY`, `ZOOM_SDK_SECRET`, `ZOOM_MEETING_NUMBER`, `ZOOM_MEETING_PASSWORD`, `ZOOM_ROLE` and `ZOOM_ZAK`. This list comes from the environment-variables reference in the meeting-sdk skill of the Zoom plugin for Claude, found under `partner-built` in the GitHub repository anthropics/knowledge-work-plugins.